**Q: My subagent setup works nicely when it hands off four tasks. Why shouldn't I just point it at four hundred?**

Two properties of subagents in the Claude Agent SDK get in the way. First, every worker's result lands back in the lead agent's context, which is fine for four delegations but not for four hundred. Second, the plan lives only in Claude's context, so interrupting the run restarts the work from scratch.

A dynamic workflow is built for larger jobs. It is a JavaScript script executed by the Claude Code runtime, it keeps intermediate results in script variables, and it is resumable within the same session. It spawns many subagents, so it uses more tokens, and it requires Claude Code v2.1.154 or later (Python `claude-agent-sdk` 0.2.90 and up).